**Why are there sandbox pods on my EKS cluster when no Claude Managed Agents session is running? I just installed `cma-sandboxes`.**

Those are most likely the warm pool. The `cma-sandboxes` Helm chart, which gives each Claude Managed Agents (beta) session its own pod on your Kubernetes cluster, keeps pods ready for new sessions. It holds two by default, and that number is the default of the chart's `sandbox.warmPoolSize` setting.

The behavior depends on the platform. The chart keeps the warm pool except on Google Kubernetes Engine (GKE). Spare pods are therefore expected on Amazon EKS and other clusters, and you shouldn't expect to find them on a GKE cluster.